**Q: I assume the appendix in the S&P Global earnings preview just says "S&P Capital IQ" next to a raw number like quarterly revenue. Is there any more detail than that?**

There is. In the appendix of the earnings-preview-beta template, from the S&P Global plugin in Anthropic's anthropics/financial-services repository, a raw quarterly financial figure is cited to S&P Capital IQ together with the exact data call behind it. Revenue follows this pattern:

```
get_financial_line_item_from_identifiers(identifier='[TICKER]', line_item='revenue', period_type='quarterly', period='[Q# FY####]')
```

The bracketed placeholders are filled with the company's ticker and the fiscal quarter. Other figures change the `line_item` value: the template shows `diluted_eps` for diluted earnings per share and `gross_profit` for gross profit.